**Q: I've heard that asking the Redshift Data API for CSV output means using a different action to read the results. Is that so?**

It is. `ResultFormat` is `JSON` by default and can be set to `CSV`. The redshift-api skill in Anthropic's claude-tag-plugins repository says a statement submitted with `ResultFormat: "CSV"` must be fetched with `GetStatementResultV2`, which takes the same request as `GetStatementResult`:

```json
{"Id": "...", "NextToken": "..."}
```

In the response, `Records` is an array of `{"CSVRecords": "<csv text>"}` chunks. Each chunk is about 1 MB, a page holds up to 15 MB, and `NextToken` pages through the rest. The response also has a top-level `"ResultFormat": "CSV"` field.